The orchestrator in Claude Code self-hosted environments is the subcommand that polls Anthropic for spawn requests and runs the `spawn-runner` hook to start on-demand runners. Self-hosted environments are a public beta on Team and Enterprise plans. The orchestrator keeps no state between polls, so two or more replicas can run against the same environment for availability. Exactly one replica claims each spawn request, and the claim happens server-side. The replicas have one shared requirement: all of them must use the same `--expected-spawn-seconds` value.